Two engineers maintaining a sync service for a construction firm disagree about server errors. One wants to repeat any call that returns 500. The other wants to give up at once and page somebody.

For the Compliance API on Claude Platform, neither fixed rule fits. Whether a 500 Internal Server Error should be retried depends on a response header named `x-should-retry`, and a client should look at it before making another attempt.

```python
def retry_hint(response):
    if response.status_code == 500:
        return response.headers.get("x-should-retry")
```

This Python function reads the header from the service's HTTP response object so that the retry logic can act on it. A value of `false` means the request should not be repeated. If the engineers then take the failure to support, they should include the value of the `request-id` response header.